Months ago, Marcus, who looks after a lab workstation, told the sandbox to stay out of three folders in his user directory. Today he refreshes the setup without mentioning them and finds all three still blocked, although he now wants only one of them kept that way.

That is how Anthropic Sandbox Runtime (srt) behaves on Windows, where support is in alpha. Persistent exclusions, the paths kept out of the profile read grant for every session, are recorded with the grant and stay excluded on later runs that do not name them.

To change the set, Marcus gives the list he wants and makes it the whole added list, using `replaceExclusions: true` or the matching flag:

```
srt-win profile grant --exclude <path> --replace-excludes
```

Only exclusions that were added are replaced. Nothing removes a built-in exclusion.